The developer of a comic-book price guide wants to compare answers from `claude-opus-5-6` with and without the step where Claude trims a fetched page by running code. Swapping in the oldest tool version would do it, but the developer prefers to keep the version fixed and change one setting.

That step is dynamic filtering in the web fetch tool, and `allowed_callers` switches it off. In the Python SDK:

```python
tools=[{
    "type": "web_fetch_20260318",
    "name": "web_fetch",
    "allowed_callers": ["direct"],
}]
```

The setting also bears on Zero Data Retention (ZDR). `web_fetch_20260209` and later versions are not eligible for Legacy ZDR or EFS ZDR by default, and dynamic filtering is the reason, so `"allowed_callers": ["direct"]` is the workaround. Apart from that, web fetch is ZDR eligible, with restrictions applying to Covered Models.